**Q: Revenue breakdowns in an initiating-coverage report: which tab, which rows?**

Both come from the `Revenue Model` tab of `[Company]_Financial_Model_[Date].xlsx`, according to Task 5 (Report Assembly) of the initiating-coverage skill in Anthropic's anthropics/financial-services repository. Table 3, Revenue by Product, has 20-30 rows showing each product category, and its data typically starts around row 5. Table 4, Revenue by Geography, has 15-20 rows showing each geographic region, typically starting around row 40. Those row positions are typical rather than fixed. Each table has columns for the product name or region, historical years, projected years, % of Total and YoY (year-over-year) Growth.